Vision, the feature that lets Claude take images as input, has stable status on every platform that lists it. Those platforms are the Claude API, Amazon Bedrock, Amazon Bedrock (bedrock-runtime), Claude Platform on AWS, Claude Models on Google Cloud (Anthropic managed), Claude Models on Google Cloud (Google managed), and Microsoft Foundry. Both Bedrock entries and the Google-managed offering are restricted to base64 image sources and have lower request size limits.